**Q: If I hook a GitHub repo up to Claude, what does it actually get to read?**

Claude's GitHub integration, which adds repository content to a chat or a project in the Claude apps, retrieves three things: file names, file contents, and branch content. That gives Claude the code itself as context for development questions. You could ask it to explain how request authentication works in the repository, or where the retry logic is and what happens when it gives up, because those answers live in the files. Commit history, pull requests, issues, and repository metadata are left out. The integration is available on every plan, including Free, and works with public repositories and with private repositories you grant access to.